**`-32602` for a missing MCP resource**

When a client asks a Model Context Protocol (MCP) server for a resource that cannot be found, the code to expect under the specification revision dated 2026-07-28 is `-32602` (Invalid Params). The older value for this situation was `-32002`. SEP-2164 replaced it so that MCP would line up with the JSON-RPC specification in its resource-not-found error.